**Q: I heard ENISA dropped its RSS feeds. Is that true, and how should reg-feed-watcher follow it now?**

It is true, according to the Regulatory Source Catalog for the reg-feed-watcher skill in Anthropic's claude-for-legal regulatory-legal plugin, whose URLs were verified as of May 2026. The catalog warns that ENISA, which covers cybersecurity and NIS2 guidance, discontinued its RSS feeds with its new website, so it lists no feed URL for the agency. Email alerts are the only option until a new subscription mechanism launches; the catalog cites `enisa.europa.eu/rss-feeds-discontinued-new-subscription-mechanism-coming-soon` for this. In the catalog's format key, email-only delivery requires a Gmail or Outlook MCP.